**Memories have paths, so I've been treating the path as the key. If a memory moves to a new path, is my saved reference dead?**

Save the ID and it won't be. In a Claude API memory store (beta), you retrieve, update, or delete a memory by passing its ID, the `mem_...` value, and that ID does not change when the memory's path changes. The path says where the text document currently sits inside the store, while the ID is the stable handle. After a move, the same request still finds it, and the `path` field of the response tells you the current location:

```
GET /v1/memory_stores/{memory_store_id}/memories/{memory_id}
```